Different needs point to different built-in color themes in Claude Code. For colorblind-friendly colors, choose `"dark-daltonized"` or `"light-daltonized"`. For an interface drawn only from the terminal's own ANSI palette, choose `"dark-ansi"` or `"light-ansi"`. To have Claude Code follow whether the terminal background is light or dark, use `"auto"`, and for a fixed look use plain `"dark"` or `"light"`. Each of these strings is a value of the `theme` setting, for example:

```json
{"theme": "light-daltonized"}
```